`ANTHROPIC_ENVIRONMENT_KEY` and `secret` are the two credentials a self-hosted Claude Managed Agents worker (beta) handles. The first is the environment service key, which authorizes polling the environment's work queue and submitting results back to sessions. The second, named `Secret` in C# and Go, is per session: a claimed work item can carry it, and the worker uses it in place of the key. Memory store access needs the `secret`, since those endpoints reject the environment service key. On a cloud platform, the worker authenticates with that platform's credentials instead of the key.